**New to this. My AWS credentials come in three parts: an access key ID, a secret key and a session token. The first two fit in curl's `--user` option, but where does the token go when I start a Claude Managed Agents session on Claude Platform on AWS?**

It goes in its own request header, `x-amz-security-token`. Anthropic's example for the beta Create Session endpoint (POST `/v1/sessions`) on Claude Platform on AWS passes all three credentials like this:

```bash
--aws-sigv4 "aws:amz:$AWS_REGION:aws-external-anthropic" \
--user "$AWS_ACCESS_KEY_ID:$AWS_SECRET_ACCESS_KEY" \
-H "x-amz-security-token: $AWS_SESSION_TOKEN"
```

The access key ID and secret access key stay in `--user`, and the header carries `$AWS_SESSION_TOKEN` alongside them. That token is an AWS credential, not the ID of the Managed Agents session that you are creating.